`composer require "anthropic-ai/sdk"` upgrades the Anthropic PHP SDK for the Claude API, and it is the fix for one specific failure. If a call written with named arguments, such as `model: 'claude-opus-5-6'`, stops with `Unknown named parameter $model`, the installed SDK is v0.4.0 or earlier. Named arguments in streaming calls need v0.5.0 or later.

```
composer require "anthropic-ai/sdk"
```